# Worked example: screening a cache-eviction algorithm

Anthropic's GitHub repository anthropics/claude-for-legal contains the ip-legal (IP Counsel) plugin, whose `invention-intake` skill triages incoming invention disclosures. The skill's own example passes a short description as the argument:

```
/ip-legal:invention-intake "a new cache-eviction algorithm that uses a learned model rather than LRU; conceived Q1 this year, not yet disclosed, engineering prototype in internal staging"
```

**Intake.** When a disclosure is supplied, the skill has Claude read it. The command also accepts just a title or no argument. If no disclosure is given, Claude is to ask seven questions together and wait: what the invention is, which problem it solves, how it differs, who the inventors are, whether it has been publicly disclosed, what its status is, and which technology area it falls in. The sample line touches several of these, including the difference (a learned model in place of LRU), disclosure (none yet) and status (a prototype in internal staging).

**Screening.** The algorithm then goes through six screens, and each is marked ✓, 🟡 or 🔴 with a one-line reason:

1. Novelty signals
2. Obviousness flags
3. § 101 eligibility
4. Public disclosure / bar dates
5. Detectability
6. Strategic value

**Verdict.** One of three outcomes follows. PURSUE means scheduling a prior-art search and attorney review. INVESTIGATE names a specific open item on which more information is needed. DECLINE comes with a concrete reason.

However well the algorithm fares, the skill forbids calling it "patentable." The strongest statement allowed is that it "passes the initial screen, warrants investigation." Any point on which Claude is unsure is to be flagged for a registered patent attorney or agent to decide.